Sales reps at a software reseller use their own iPhones, and none of those phones is enrolled in Microsoft Intune. Hannah, the IT coordinator, is drafting deployment steps for the managed Claude app and wonders how to deliver it to devices that she doesn't control.

With Claude for Intune, the managed version of Claude for iOS for Enterprise plan organizations, personal devices that aren't enrolled use app protection only. Hannah doesn't need to add or assign the app in Intune. Reps install "Claude Intune" from the App Store and sign in with "Continue with Microsoft", and her app-protection policy applies after they sign in. That policy must exist first, because anyone without one is signed out right away.

Listing the app in Company Portal as well is optional. For that, she adds it as an iOS store app and assigns the user group as "Available with or without enrollment".